**Do Claude Managed Agents agents disappear when a session ends? I want to know whether my Ruby app has to rebuild one every time a user starts a task.**

They're persistent, so there's nothing to rebuild. Call `client.beta.agents.create` once, save the ID it returns, and hand that ID to each later `client.beta.sessions.create`. In production the create call belongs in setup; `agents.create` should stay out of the request path. What runs per task is only the session call, where `agent_id` is the value you stored and `environment` is your existing environment:

```ruby
session = client.beta.sessions.create(
  agent: agent_id,
  environment_id: environment.id,
  async_tools: {type: "enabled"},
  title: "Quickstart session"
)
```

One stored ID serves every session that uses that agent.